A fitness group owns several gym brands, each with its own Claude organization under one parent. A single credential feeds a group-wide activity report. After someone disables it, the developer at one brand doesn't know whom to ask or where.

The Compliance API responds with a 401 `authentication_error` reading `API key has been deactivated.` If the parent organization is enrolled in Centralized Management, a disabled key that works across all organizations is re-enabled by an owner of the parent organization. That owner does it on the API keys page at `admin.claude.com/api-keys`.

The developer's step is therefore to send the request to a parent organization owner, then resend the failed call once the key is active again. The same message also appears for a deleted key. In that case nobody can restore it, and the report must be switched to a newly created key.